A music school's timetable site runs on PHP, and its developer wants Claude to look up free lesson slots. Having seen a colleague's Python project describe its tools purely through function signatures, the developer adds type hints to a PHP function and looks for the call that converts them.

The Claude PHP SDK works differently. Its `BetaRunnableTool` generates no schema. It wraps a run closure, the code that executes the tool, around a JSON schema written by hand. Automatic generation in the beta Tool Runner covers Python, TypeScript, Java, Go and Ruby. The PHP tool definition uses the raw format:

```json
{
  "name": "find_free_slots",
  "description": "Call this when the user asks which lesson times are open",
  "input_schema": {
    "type": "object",
    "properties": {
      "instrument": {"type": "string", "description": "Instrument to be taught"}
    },
    "required": ["instrument"]
  }
}
```

The same raw format serves the manual tool-use approach and SDKs without tool runner support.